A mid-conversation `role: "system"` message, an operator instruction appended to `messages[]` in the Claude API, needs extra wording on Claude Opus 5.6 when it follows tool results. Claude Opus 5.6 might ignore such a message unless it names its source. Open the application's own text with a line such as "This app received the following while you were working."